**`usage` on a session thread**

The `usage` object of a Managed Agents session thread (Claude API, beta) reports cumulative usage and is null until the thread's first idle transition. Its optional fields are `input_tokens`, `output_tokens`, `cache_read_input_tokens`, `cache_creation` (broken down by cache TTL), `list_cost`, `server_tool_use` and `active_seconds`. `server_tool_use` is absent until server-tool tracking is available for the thread. `active_seconds` equals `stats.active_seconds` and is repeated so that `usage` carries every quantity the thread's cost is priced on.